**How to answer a `view` request from the Claude memory tool**

The memory tool on the Claude API (Claude 4 and later models) lets Claude keep files between conversations, and your application runs every file operation. These steps cover the `view` command.

**1. Read the request.** It arrives as a `tool_use` block named `memory`:

```json
{
  "type": "tool_use",
  "id": "toolu_01C4D5E6F7G8H9I0J1K2L3M4",
  "name": "memory",
  "input": {"command": "view", "path": "/memories"}
}
```

Reading one file uses the same command with a longer path, such as `/memories/customer_service_guidelines.xml`.

**2. Check the path.** Confine every operation to the `/memories` directory. This safeguard is called path traversal protection.

**3. Translate the path.** `/memories` is only a prefix. Map it onto your real storage, for example a per-user directory or database keys.

**4. Format the content.** In Anthropic's example, a directory view opens with a header sentence and then gives one size and path per line, separated by a tab. A file view opens with "Here's the content of /memories/customer_service_guidelines.xml with line numbers:" and puts a line number and a tab before each line of the file.

**5. Return a `tool_result`.** Copy the request's `id` into `tool_use_id`:

```json
{
  "type": "tool_result",
  "tool_use_id": "toolu_01C4D5E6F7G8H9I0J1K2L3M4",
  "content": "Here're the files and directories up to 2 levels deep in /memories, excluding hidden items and node_modules:\n4.0K\t/memories\n1.5K\t/memories/customer_service_guidelines.xml\n2.0K\t/memories/refund_policies.xml"
}
```

Repeat the five steps for each further `view` that Claude requests.